Dana administers laptops for a game studio where disks fill up fast. She wants Claude Code's old session files removed after two weeks on every machine, but developers edit their own settings files and sometimes break them. Her worry is that one typo stops the cleanup.

The answer is to provide `cleanupPeriodDays` through managed settings, which rank above both the project's `.claude/settings.json` and the user's `~/.claude/settings.json`:

```json
{
  "cleanupPeriodDays": 14
}
```

Claude Code's retention sweep deletes session data older than this number of days. It pauses when Claude Code can't safely determine the period, for example because a settings file can't be parsed. When managed settings provide `cleanupPeriodDays`, Claude Code runs the sweep at the managed value even when a lower-priority settings file has errors. The minimum value is 1, and `0` fails validation. Sessions run with `claude -p` and `--bare` still skip the sweep.